**Q: Where's my receipt? Claude Max, bought on the website.**

It's in Claude's billing settings. For a Claude Pro, Max, or Ultra plan purchased on the web:

1. Click your initials or name in the lower left corner and choose "Settings" from the menu.
2. Go to Settings > Billing.
3. Look for the Invoices section.
4. Click "View" next to the invoice you want to open.

These steps cover web subscriptions. Anyone who subscribed through Claude for iOS or Claude for Android finds receipts in their Apple App Store or Google Play account instead, because the app store handles that payment.